**Quicker answers from Claude Opus 5.6 on Google Cloud**

A company runs a live pair-programming assistant on Google Cloud with Claude Opus 5.6. Engineers like the answers but dislike watching long code blocks come out slowly. The company is willing to pay more for quicker output without changing models or clouds.

Fast mode addresses this: it delivers faster output at premium pricing. For Claude Opus 5.6 it is available on both Google Cloud offerings, Claude Models on Google Cloud (Anthropic managed) and Claude Models on Google Cloud (Google managed). The developer turns it on by setting `speed: "fast"`, which in a JSON request looks like this field:

```json
"speed": "fast"
```

On the Google managed offering, the field goes on a Messages API request, and Google Cloud sets the prices. A team on that offering should take its fast mode cost estimates from Google Cloud's pricing.